**Self-test: is client-side fallback supported here?**

Client-side fallback is Claude SDK middleware that retries a refused request on the next model you list. It's in beta on select models. Decide whether each setup is supported, then read the answer.

**1. An agent on Managed Agents running Claude Opus 5.5.**
Not supported. The model doesn't matter here: the feature works only through the Messages API and is unavailable for Managed Agents.

**2. Claude Sonnet 5.6 on Amazon Bedrock.**
Not supported. Amazon Bedrock's eight models are Claude Fable 5.1, Fable 5, Mythos 5.1, Mythos 5, Opus 5.5, Opus 5, Sonnet 5.5, and Haiku 5.5.

**3. Claude Mythos 5 on Amazon Bedrock (bedrock-runtime).**
Not supported. The bedrock-runtime list has Fable 5.2, 5.1, and 5; Mythos 5.2 and 5.1; Opus 5.6, 5.5, and 5; Sonnet 5.6 and 5.5; and Haiku 5.5. Mythos 5 is absent, although Amazon Bedrock supports it.

**4. Claude Fable 5.2 on Claude Platform on AWS.**
Supported, in beta on the Messages API. That platform covers Fable 5.2, 5.1, and 5; Opus 5.6, 5.5, and 5; Sonnet 5.6 and 5.5; and Haiku 5.5.

**5. Claude Mythos 5.1 on Claude Platform on AWS.**
Not supported. No Mythos model is covered there.

**6. Claude Sonnet 5.6 on Microsoft Foundry hosted on Azure.**
Supported, in beta on the Messages API. It's one of five models, along with Opus 5.5, Opus 5, Sonnet 5.5, and Haiku 5.5.

**7. Claude Fable 5 on Microsoft Foundry hosted on Azure.**
Not supported. The Azure-hosted variant covers no Fable or Mythos model, and it doesn't cover Opus 5.6.